**We push a `managed-settings.json` for Claude Code, and now our Claude Desktop on 3P sandbox limits seem to be ignored in Code. Can both policies apply?**

Yes. By default, Claude Code treats your managed settings as the administrator policy and ignores the managed policy values from Claude Desktop on third-party (3P). Add this to the Claude Code managed settings you deploy:

```json
{
  "parentSettingsBehavior": "merge"
}
```

Claude Desktop's policy values are then layered under your Claude Code policy. The key needs Claude Code v2.1.133 or later, which Claude Desktop on 3P includes. Claude Code never merges the output of a `policyHelper` with Claude Desktop's values. The place to set the key also differs if your sessions use server-managed settings or a Claude apps gateway's `code` settings.